A user who is signed in to a website in their everyday browser shouldn't expect Claude to have that login when it opens its own browser in Claude Cowork. Logins become visible to Claude only if the user decides to import them. The reason is that Claude's browser in the Cowork desktop app, known as the built-in browser, is a different browser from the user's own.